Yuki keeps an internal inventory of the identity providers that her organization has asked Anthropic to trust, and she needs to decide which columns the table should have. The rows will come from the Claude API's Create Federation Issuer endpoint (`POST /v1/organizations/federation_issuers`), which registers an OpenID Connect (OIDC) issuer and returns a `FederationIssuer` object with status 200.

The response has fifteen fields:

- Identity: `id`, `type`, `name`, `issuer_url`
- Token checking: `jwks`, `check_jti`, `max_jwt_lifetime_seconds`
- Signing-key polling: `jwks_polling_disabled_at`, `poll_status`
- History: `created_at`, `created_by_actor_id`, `updated_at`, `updated_by_actor_id`, `archived_at`, `archived_by_actor_id`

Yuki allows nulls for `archived_at`, `jwks_polling_disabled_at`, `poll_status` and the three actor IDs. The request itself requires an OAuth access token with the `org:admin` scope, and Admin API keys are not accepted.